The Claude Console playground is not covered by legacy zero data retention (Legacy ZDR). The exclusion is written broadly, as any usage in the Claude Console, and playground is named as part of it. An organization with Legacy ZDR enabled is covered for eligible features of the Claude Messages and Token Counting APIs, while a prompt that one of its developers tries out in playground has no such protection.